**No Anthropic account yet, zero setup done. What's the shortest route to a working Claude API credential?**

The credential for calling the Claude API from code is a Developer API key, and it comes from the Claude Console:

1. Go to platform.claude.com and sign in. With no account yet, create one there.
2. Open the API keys page at `platform.claude.com/keys/api-keys`.
3. Click **Create key**, then name the key and choose its settings.

One precondition applies: your role must allow you to create a key. Have a safe place ready for the result, such as a secrets manager, because the Console displays the full key only once.